**How the agent's model determines who can read the advice**

An advisor in Claude Managed Agents (beta) is a model that the primary thread of a session consults during a turn. Two properties of the advisor model matter to a developer: how capable it is, and whether it delivers advice as plaintext or in redacted form. The agent's own model constrains both.

Capability is checked first in practice, since the platform validates the pair at the moment the agent is saved and answers an invalid one with a 400. The advisor has to reach a minimum capability bar, and the agent's model cannot be stronger than the advisor. A pair of equally capable models is allowed.

Visibility depends on which advisor is chosen. A redacted advisor gives its advice to the agent server-side, and the client receives only this content:

```json
[{"type": "redacted"}]
```

Claude Opus 5.6 (`claude-opus-5-6`) is the default advisor choice and behaves this way. A plaintext advisor, of which `claude-opus-4-8` is an example, delivers text that the client can read, but it is accepted only when the agent runs on `claude-opus-4-8` or a model below it.

Consider an application that prints each piece of advice beside the agent's output. With both agent and advisor on `claude-opus-4-8`, the panel has text to show. After the agent moves to `claude-sonnet-5-6`, that option is gone. Agents on Claude Sonnet 5.5 and later, Claude Opus 5 and later, Claude Fable 5.1 or 5.2, and Claude Mythos 5.1 or 5.2 can pair only with redacted advisors. The agent still reads the advice, while the panel can report only that a consultation delivered something.